**One exception to the `/v1/chat/completions` error form**

Error handling that expects every `/v1/chat/completions` failure to include `x-request-id` will look in the wrong header for one linked billing error. In the Claude Platform OAuth beta, a certain refusal arrives from that endpoint shaped like a `/v1/messages` error, with the ID under `request-id`. That refusal is the `401` for an access token, such as the token of a customer who linked their Claude organization to your app. Since both endpoints return it the same way, parse it as a `/v1/messages` error whichever endpoint you called.